**I'm new to this and just came across PlaceCall while browsing plugins for Claude. What kinds of everyday things would I use it for?**

PlaceCall's marketplace listing names four uses for the plugin, which phones US businesses for you with an AI caller. You can have it check whether a place is open. You can have it confirm hours or availability. It can ask a specific question that you want answered, and it can book a table. A reasonable first request would be asking PlaceCall to call a restaurant and find out whether it has a table free tonight.